Lesson 4 of Anthropic's article "Building effective human-agent teams" (June 24, 2026) is "Build trust over time." It says that teams at Anthropic grant agents autonomy in proportion to the reliability those agents have demonstrated, and then expand that autonomy deliberately. The article reports that engineers have successfully dispatched agents on their team to handle 500 bug fixes independently, while adding that things "certainly didn't start off that way."